**Q: The `ant` login under my `admin` profile succeeded. How do I hand that token to the Claude SDK so my script's calls use it?**

Export it as `ANTHROPIC_AUTH_TOKEN`, after clearing any API key from the shell:

```bash
unset ANTHROPIC_API_KEY
export ANTHROPIC_AUTH_TOKEN=$(ant auth print-credentials \
  --profile admin --access-token)
```

The `ant auth print-credentials` call supplies the `org:admin` access token for the `admin` profile, and `export` places it in the environment. From then on, the SDK and the `ant` CLI in that shell send the token on every call, no matter which profile happens to be active.

Don't skip the `unset` line. As long as `ANTHROPIC_API_KEY` has a value, both the SDK and the CLI authenticate with the key and leave the token unused.